`end_turn` is the `stop_reason` value that ends a traditional tool calling loop with the Claude API. When `response.stop_reason == "end_turn"`, a Python application using the Anthropic SDK can take the final answer from the first text block in `response.content`. The `next()` call below accepts both `BetaTextBlock` and `TextBlock`, and it yields `None` if the response has no text block.

```python
if response.stop_reason == "end_turn":
    final_response = next(
        (
            block.text
            for block in response.content
            if isinstance(block, (BetaTextBlock, TextBlock))
        ),
        None,
    )
```